Real-time Media Streams, abbreviated RTMS, is named in the Zoom plugin's Linux transcription bot guide as the alternative for invisible bots. The bot that the guide itself describes works differently: it is built with the Zoom Meeting SDK for Linux and joins Zoom meetings as a visible participant. RTMS appears among the guide's related use cases.